Raising `max_tokens` from 21,333 to 21,334 is enough to stop a non-streaming Messages call in the Anthropic TypeScript SDK, provided no `timeout` has been set. Past 21,333, the SDK's time estimate goes over 10 minutes, so it holds the request back and throws an `AnthropicError`. Streaming is the recommended fix. Staying at or under 21,333 also works, and setting a `timeout` is the fallback when you can do neither.

```typescript
// At the limit, so the SDK sends it without streaming
const message = await client.messages.create({
  max_tokens: 21333,
  messages: [{ role: "user", content: "Hello, Claude" }],
  model: "claude-opus-5-6"
});
```